Developers at a software startup complain that the automated security check on their pull requests raises too many false alarms. They ask the platform engineer to switch it off.

Anthropic's "Preparing your security program for AI-accelerated offense" advises against that. It recommends adding static analysis and AI-assisted code review to the continuous integration pipeline and blocking merges on high-confidence findings, because bugs that reach production should be assumed to be found eventually. If false positives make blocking impractical, Anthropic says to keep the check and address the tooling. The engineer therefore leaves the check in place and works on the tool that produces the noise.

When the team asks what counts as passing, the article has a reference: the OWASP Application Security Verification Standard defines what "passing" a test looks like at three different levels of rigor.